A newly promoted engineering manager is about to review his team's first design for an AI agent and wants a short checklist to judge it against. Anthropic's guide "Building effective AI agents" supplies one in the form of five design best practices:

1. Start simple, scale intelligently.
2. Choose the right model for the job.
3. Practice modular design.
4. Extend capabilities with Agent Skills, which are modular packages of specialized knowledge, workflows and tool integrations.
5. Build observable systems that explain themselves.

He can turn each one into a question for the review. Does the agent do one thing well before trying more? Does the model fit the task? Can parts be swapped without a redesign? Is expertise packaged as Skills? Can the team see why the agent acted as it did? The guide presents these as foundations that come before any specific architecture pattern.